A Claude Managed Agents session that was stopped by a pause of its flagged agent picks up again at its next message, once the pause is lifted. The block on new sessions goes away at that point too, although the ended sandboxes stay gone. An administrator handling a risk detection flag gets this result by resuming the agent through **Resume** and then **Resume agent**.